Before stepping away for coffee, a frontend developer likes to know how long his cached conversation will stay reusable. A Claude Code status line script can print the time left, using the `prompt_cache` object in its stdin JSON (v2.1.251 or later). `ttl` is the cache lifetime of the current cached prefix, either `"5m"` or `"1h"`. `expires_at` is the moment when that prefix leaves its TTL and goes cold, in Unix epoch seconds, the same unit as `rate_limits.*.resets_at`.

```bash
input=$(cat)
EXP=$(echo "$input" | jq -r '.prompt_cache.expires_at // empty')
if [ -n "$EXP" ]; then
  echo "cold in $((EXP - $(date +%s)))s"
fi
```

The emptiness check matters, because `expires_at` is `null` when the last response reported no cache tokens.